Because always-on agents do most of their work in the background, their users receive an outcome and a few details instead of a step-by-step stream. Outgoing messages wait in their own table until a dispatcher, typically a background service, reads what is pending, chooses what to deliver, and sends it. This mirrors the incoming side, where a worker reads the event inbox. Requests from tool calls deferred for user input may take this route or appear directly in the interface. Anthropic's "Building always-on agents" names the table the outbox.